About one second per question was the pace when the Claude Cookbook's July 2024 guide to retrieval augmented generation scored its re-ranking pipeline, in a recorded run with Claude 3 Haiku generating and Claude 3.5 Sonnet judging. Each of the 100 questions triggered a single call in which Claude re-ranked the candidate documents. Interim averages for precision, recall and Mean Reciprocal Rank appeared at 10, 20, 30 items and onward. The step producing this output was the Level 3 Python call `evaluate_retrieval(retrieve_advanced, eval_data, level_three_db)`.